**Q: The runner skipped a read-only repo because it lacked access. I've now granted access. Is that repo gone from the session for good?**

No. A Claude Code self-hosted runner performs the repository access check again each time the session starts on a runner. Once the runner's git identity has read access, the next start clones the repository that was skipped earlier with `[runner:warn] could not access context source`. This skipping applies to runners with no `checkout` hook and to repositories the session only reads from. Before v2.1.274, the runner didn't skip in these cases, and each such access refusal failed the session start. Self-hosted environments, which run Claude Code cloud sessions inside your network, are in public beta on Team and Enterprise plans.